**To stop Claude Opus 4.8 from over-explaining, should I paste in samples of bloated answers labeled "bad", or samples of the tight answers I want?**

Use the tight ones. When you notice a specific kind of verbosity from Claude Opus 4.8, such as over-explaining, additional instructions in the prompt can prevent it, and the form they take matters. Positive examples, which show Claude communicating at the appropriate level of concision, tend to be more effective than negative examples. They also tend to beat instructions that tell the model what not to do. For a support bot, that could mean including a typical customer question alongside a reply of the length and depth you consider right.